# Decision Guide: Handling Each Message Batch Result in Rust

When a Rust program reads results from the Claude API's Message Batches API, every line has a `result` field of type `MessageBatchResult`, an enum. The variant decides where to look next.

| Variant | What it carries | What to read |
|---|---|---|
| `Succeeded(result)` | `result.message` | `stop_reason` first, then `text()` |
| `Errored(result)` | `result.error` | the error kind, through `ErrorEvent` |
| Any other (canceled or expired) | matched as `other` | `other.kind()` |

**Is the variant `Succeeded`?** A message exists, but it may not be a finished answer. The stop reason, which records why the message ended, settles the question. When `result.message.stop_reason` is `Some(StopReason::EndTurn)`, the message completed normally and `result.message.text()` is the answer. Any other value, such as a refusal or a cutoff, should be reported with the line's `custom_id`.

**Is the variant `Errored`?** Convert the error before asking for its kind:

```rust
anthropic::ErrorEvent::from(&result.error).kind()
```

The value can be logged with the `{:?}` format.

**Is it neither?** The request was canceled or it expired. A catch-all arm tells the two apart, because `.kind()` can be called on the result itself:

```rust
other => eprintln!("[{id}] {}", other.kind()),
```

In that arm, `id` holds `line.custom_id`. The catch-all matters in programs that cancel work, which in the Rust SDK is done with `batches.cancel(&batch.id).await?` on the handle returned by `client.messages().batches()`.